**Naming the output format in a Claude Tag schedule**

The output format belongs in the scheduling message when you set up a recurring dashboard check with Claude Tag in Slack. Stating a format such as "one line per service" makes every post read the same way. In this prompt, the schedule and the format appear together:

```text
@Claude every morning at 7, check the service dashboards and post one line per service: green, or what's off and since when.
```